**Can we stop developers from running a Claude Code version that our admins haven't approved?**

Yes. Claude Code 2.1.163, released June 4, 2026, added two managed settings for this purpose: `requiredMinimumVersion` and `requiredMaximumVersion`. They set the lower and upper ends of an allowed version range. When the installed version falls outside that range, Claude Code refuses to start and directs the user to an approved version. The check blocks startup, so a developer on a build that is too old or too new can't begin working until they move to a version inside the range. Anyone can see which version they have installed by running `claude --version`.